AirOps, a plugin for Claude in the marketplace on claude.com, opens its tool list with four workspace and Brand Kit tools. One of them, `list_workspaces`, is named for workspaces, and the other three are named for Brand Kits: `list_brand_kits`, `get_brand_kit` and `list_brand_kit_competitors`. Two further tools follow them on the listing, `list_personas` and `list_topics`.